**Q: If I pass my own text as the system prompt in the Agent SDK, it gets added on top of the default one, correct?**

No, it replaces the default entirely. In the Claude Agent SDK, a custom string given as `systemPrompt` (TypeScript) or `system_prompt` (Python) is the only system prompt the SDK sends.

```typescript
const customPrompt = "You are a Python coding specialist.";
const options = { systemPrompt: customPrompt };
```

```python
custom_prompt = "You are a Python coding specialist."
options = ClaudeAgentOptions(system_prompt=custom_prompt)
```

With a custom string, you are responsible for supplying any tool guidance and safety instructions that your agent still needs. If you want to add text while keeping Claude Code's prompt, use the `claude_code` preset with its `append` property instead.